**My PDF Skill opens by explaining the PDF format and pip. Is that harmful?**

*It seemed like a friendly introduction before the Python code.*

It roughly triples the cost. An Agent Skill instruction that describes what PDFs are, why a library is needed and that it must be installed with pip runs to about 150 tokens. A concise one takes about 50:

````markdown
## Extract PDF text

Use pdfplumber for text extraction:

```python
import pdfplumber

with pdfplumber.open("file.pdf") as pdf:
    text = pdf.pages[0].extract_text()
```
````

This version names the library and shows the Python call, and nothing more. It assumes Claude already has information about PDFs and about how libraries work, which is why the verbose introduction counts as the bad example. Replace your opening paragraph with the single line naming pdfplumber.